`Prod-CI`, `prod_ci` and `prod ci` all fail as labels for a Workload Identity Federation issuer, rule or service account on Claude Platform. The first has uppercase letters, the second an underscore, and the third a space. Rewriting the label as `prod-ci` satisfies the regular expression `^[a-z0-9-]+$` and the length limit of 1 to 255 characters, which are the two constraints on the `name` field.